Drafting a new legal document from a team's own precedents, after searching and retrieving files from its repository under the organization's permissions and governance policies, is what Claude does through the NetDocuments connector. Reaching matter history, documents and institutional knowledge in a permission-bound, auditable way, with no bulk export or custom integration, is the role of the iManage connector. Anthropic lists both as the document management MCP connectors in "Claude for the legal industry."